The claims subagent of the support-desk example in anthropics/single-agent-loop-kit received the verdict `keep`, with high confidence, in the as-tool run's single loop plan of 2026-10-09. In the example an outside insurer runs this agent and requires the claim record to be the customer's own conversation with it. The `handoff_to_claims` tool and `ClaimsSession` stay while other glue between agents is removed. The plan also lists `claims.md`, Harbor Mutual's prompt, under "Not ours to edit".